**The Terraform apply for our Enterprise Frontier Safeguards bucket finished. Can I delete the folder now? I figured the state was stored remotely.**

Keep it. The Terraform file for customer-owned Amazon S3 storage in Enterprise Frontier Safeguards (beta) contains no backend block, so Terraform's state, its record of the resources it manages, stays in the folder where you ran the apply. Preserve the entire folder, including these items:

```
terraform.tfstate
.terraform/
.terraform.lock.hcl
```

Should the state go missing, your next apply will fail when it reaches the bucket. It keeps failing until you do one of two things: restore the lost state, or run `terraform import` for the resources.